A developer-controlled certificate authority (CA) has to exist before the proxy of a local MCP tunnel (Claude Platform, research preview) can get its server certificate. The quickstart creates one that lasts 3650 days and carries the subject `/CN=mcp-tunnel-ca`, with three `-addext` flags for basic constraints, key usage and the subject key identifier. In Windows PowerShell, the single `openssl req -x509` call looks like this:

```powershell
openssl req -x509 -newkey rsa:2048 -nodes `
  -keyout data/ca.key -out data/ca.crt `
  -days 3650 -subj "/CN=mcp-tunnel-ca" `
  -addext "basicConstraints=critical,CA:TRUE" `
  -addext "keyUsage=critical,keyCertSign,cRLSign" `
  -addext "subjectKeyIdentifier=hash"
```